Read-only access, limits on responses and authentication of each call are the controls stated for one life sciences connector in the Claude marketplace. Sign-in uses OAuth 2.1 and relies on an identity the user already holds with the provider. These are claims made in the listing for Maven Bio about its MCP (Model Context Protocol) server, and the identity in question is the user's existing Maven Bio one.